Measuring how many tokens context editing saves takes a before figure and an after figure, and one Claude API token counting response contains both. For example, a prompt might measure 70,000 tokens unedited and 25,000 once cleared. The before figure is `context_management.original_input_tokens`, and the after figure is the top-level `input_tokens`. This Python code uses the context editing beta and prints the difference:

```python
response = client.beta.messages.count_tokens(
    model="claude-opus-5-6",
    messages=[{"role": "user", "content": "Continue our conversation..."}],
    betas=["context-management-2025-06-27"],
    context_management={"edits": [{"type": "clear_tool_uses_20250919"}]},
)
print(
    f"Savings: {response.context_management.original_input_tokens - response.input_tokens} tokens"
)
```